The impact report from Receipts, a Claude Code plugin, covers three subjects. First, it states what the user shipped. Second, it identifies which projects that work went to. Third, it gives each project's share of the user's Claude Code usage, so the report shows how the person's use of Claude Code divides among their projects.